"Finishing work", Anthropic's suggested system prompt text for Claude Fable 5.2, leaves room for communication while discouraging pauses. Status notes are welcome, and so are clarifying questions about open decisions, but the model is told to continue any work that does not hinge on the reply. One line handles the urge to wait:

```text
If you notice yourself inviting the user to redirect you or offering to wait, instead proceed on the next part of the task.
```

The text also states that it does not override confirmation on risky or destructive actions.